**Q: My manager wants one summary of how all our ad channels did compared with last period. What's the quickest route with Adspirer Marketing Analytics?**

Run this command from the Adspirer Marketing Analytics plugin for Claude:

```
/performance-review
```

It produces a read-only cross-channel scorecard for the ad platforms you have connected. The scorecard shows spend, conversions, CPA (cost per acquisition) and ROAS (return on ad spend). It also gives a blended total across channels and the change against the previous period, which supplies the comparison your manager asked for. Since the scorecard covers connected platforms, the ones you want included need to be connected first, which the plugin's `/setup` command handles.